A hotel group wants Claude to run the night audit in a desktop front-office program. Its developer has a virtual machine ready and searches the Messages API request for a field that takes the machine's address.

He won't need one, because Claude never connects directly to the computing environment. With the computer use tool on Claude Platform, declared as `{"type": "computer_toolset_20260801"}` in `tools`, his own application stands between Claude and the desktop and does four jobs:

1. It receives Claude's tool use requests, which are `tool_use` blocks carrying `"toolset_name": "computer"`.
2. It translates each request into an action on the virtual machine.
3. It captures the outcome, such as a screenshot or command output.
4. It returns those results to Claude as `tool_result` blocks.

Every click in the audit is therefore performed by the hotel group's code, in an environment that the group controls.